How should a chat history look after one long answer arrived in four pieces? The developer of a home-renovation advisor stores each piece as its own message and keeps attaching the last token to the homeowner's follow-up question.

Both habits need to change. In Resumable Messages (Claude API beta), a resumption token continues a paused turn, and the whole turn lives in one `assistant` message. When the turn ends with a stop reason such as `end_turn`, add the final `content` to that same message. The exception is the rare `schema_enforcement_failed` case, where the response is discarded and its tool calls aren't run. The next `user` message goes out with no token. In this Python example, `blocks` holds the earlier complete blocks:

```python
messages = [
    {"role": "user", "content": "Plan a full kitchen remodel."},
    {"role": "assistant", "content": blocks + final.content},
    {"role": "user", "content": "What should I buy first?"},
]

with client.beta.messages.stream(
    model="claude-opus-5-6",
    max_tokens=32768,
    messages=messages,
    resumption={"type": "enabled"},  # no token
    betas=["resumption-2026-10-08"],
) as stream:
    response = stream.get_final_message()
```